**Q: My wrists are tired. Can I talk to Claude Code in the terminal instead of typing every prompt?**

Yes. The Claude Code CLI has voice dictation, which you switch on with the `/voice` command. Your words are transcribed live into the prompt input, so a single message can be partly typed and partly spoken.

There are two ways to record. Hold mode has you keep a key pressed while you talk, and tap mode has you tap once to begin and tap a second time to send. Dictation requires signing in with a Claude.ai account and having a local microphone.

```
/voice
```